Asking an older Opus for a very long answer, such as one approaching 128K output tokens, means the Claude API response has to be streamed. The same model takes up to 1M tokens of context, and the recommended way to have it think is adaptive thinking, which it supports. This combination of limits and requirements applies to Claude Opus 4.6.